A Python script can print one bucket's status without anyone opening the Claude Console. For an Amazon S3 bucket that serves as customer-owned storage in the Enterprise Frontier Safeguards beta, authenticate with the credentials used when setting up that storage, pass the bucket's ID to the Admin API, and read `status.type` from the response.

```python
import anthropic

client = anthropic.Anthropic()
storage_id = "estrg_01SDCCSbTxrXDpWc1phhtcfK"

storage = client.beta.organization.external_storage.retrieve(storage_id)
print(f"status: {storage.status.type}")
```

The SDK call that does this is `client.beta.organization.external_storage.retrieve`.